Before his team adopts any add-on for Claude, an engineering lead at a school software company writes a short internal note recording exactly which tools come with it. This week a developer has asked for the plugin for Zoho's app-building platform, so he needs the names spelled correctly.

The Claude marketplace listing for Catalyst by Zoho, a plugin with the tagline "Build, deploy and host apps.", has a part headed "Tools." It names four:

- `ZohoMCP_executeTool`
- `ZohoMCP_getFeatures`
- `ZohoMCP_getSchema`
- `ZohoMCP_listTools`

All four names start with the prefix `ZohoMCP_`, followed by `executeTool`, `getFeatures`, `getSchema` or `listTools`. The lead copies them into his note with that capitalization, and adds the listing's description of Catalyst by Zoho as a full-stack development platform for web applications, APIs, automation workflows, and AI-powered software.